Batch actions, member tools, configs and a `toolset_name` on results all belong to one version of computer use on the Claude API. When code for Claude's computer use tool deals with these elements, the version in question is the toolset identified as `computer_toolset_20260801`. The identifier contains the word "toolset", which matches the `toolset_name` found on its results.